When a support ticket says that a linked customer's requests are being refused, their payment situation maps to a code in Linked billing (beta, Claude API). A customer who has used up the cap on spend through your app, whose organization has reached its monthly spend limit, or whose account lacks credit able to pay, triggers `linked_organization_spend_limit_reached`. An organization that can't be billed, for example one with no billing set up, can trigger `user_profile_not_billable`.